**Q: We're iterating on binder designs over several rounds and can't afford every check each time. What does the binder-gauntlet skill suggest repeating per round?**

For campaigns short on time, the binder-gauntlet skill in the anthropics/life-sciences repository splits each design round into two groups. On the shortlist, it runs B1–B4 (chemical liabilities, charge, hydrophobic surface and aggregation-prone stretches), B7 (designability), B8 (format and manufacturability) and A8 (self-association). The skill says this group takes minutes. On the current top N designs, it runs A1 (re-prediction of the complex and agreement with the designed pose), A2 (refolding the binder as a monomer, without the target) and A5 (the function/epitope test by superposing the natural partner's complex). The results steer the campaign: designs are dropped or redesigned on what these checks show.